**We alert on every `org_domain_sso_routing_updated` event because each one means our SSO routing changed. Right?**

Not always. In the Claude Compliance API activity feed (`GET /v1/compliance/activities`), `org_domain_sso_routing_updated` (object `OrgDomainSSORoutingUpdated`) is recorded when a verified domain's single sign-on routing was saved or changed. A save that changed nothing still produces the activity.

The record lists the identity provider connections that the domain's users sign in through, both before and after: `previous_idp_connection_ids` for before and `idp_connection_ids` for after. When a save made no change, those two lists are the same. Compare them in your alerting logic, and treat the event as a real routing change only when they differ.